A publishing house keeps the instructions that guide Claude's copyediting on a shared drive, in folders with names like "style-final-v3-new". Someone changed a rule on Tuesday, the edits got worse, and nobody can say what the text looked like on Monday.

Those folders are Agent Skills, and on Claude Platform the recommended home for Skill directories is Git. A Skill directory contains `SKILL.md` and any bundled files, so it maps naturally to a Git-tracked folder.

Moving the directories into a repository gives the team three things. History tracking shows what changed and when. Pull requests provide code review, so a colleague reads a rule change before it is merged. Rollback lets the team restore Monday's text when Tuesday's edit turns out to be wrong. The developer creates one folder per Skill and routes later changes through pull requests.